**Comparison: where each March 2025 Claude 3.7 Sonnet feature was offered**

Anthropic's token-saving release of March 13, 2025 covered cache-aware rate limits, simpler prompt caching, token-efficient tool use and a new `text_editor` tool. All Anthropic API customers could use them that day, and Anthropic said they would raise the number of requests processed within existing rate limits and lower costs with minimal code changes. The platforms named for each feature differed.

| Feature | Platforms named at announcement | What the developer did |
|---|---|---|
| Cache-aware rate limits | Anthropic API | Used prompt caching with Claude 3.7 Sonnet |
| Simpler cache management | Anthropic API, Google Cloud's Vertex AI | Set a cache breakpoint |
| Token-efficient tool use (beta) | Anthropic API, Amazon Bedrock, Google Cloud's Vertex AI | Added a beta header to a tool use request |
| `text_editor` tool | Anthropic API, Amazon Bedrock, Google Cloud's Vertex AI | Provided the tool and handled its responses |

Prompt caching reuses stored context between API calls, and the simpler version took work away from the developer. Once a breakpoint was set, Claude 3.7 Sonnet read automatically from the longest previously cached prefix, with no manual tracking or selection of cached segments.

Token-efficient tool use had to be requested. The header to add to a Claude 3.7 Sonnet tool use request was `token-efficient-tools-2025-02-19`, and anyone using the SDK needed the beta SDK with `anthropic.beta.messages`.

For `text_editor`, which lets Claude make targeted edits to text, the application supplies the tool in its API requests and then processes the tool use responses.